# Design note: header handling in an MCP Streamable HTTP client

This note covers three places where an MCP client on the Streamable HTTP transport applies SEP-2243 (created 2026-02-04, Final). The SEP captures the accepted design, and later protocol changes appear only in the current specification.

**Sending notifications.** The code that sets `Mcp-Method` runs for notifications as well as requests. A POST with the body field `"method": "notifications/initialized"` goes out with `Mcp-Method: notifications/initialized`.

**Loading tools.** Tool definitions may contain `x-mcp-header`, a schema property that names a parameter to mirror into an `Mcp-Param-{name}` header. The client validates each value against the SEP's constraints. If any value in a definition fails, that tool MUST be excluded from the `tools/list` result, so that a single malformed definition cannot block the valid tools. The client SHOULD also write a warning to its log stating which tool was rejected and why.

**Calling tools.** Two cases serve as acceptance tests.

| Tool | Annotated string parameter | Argument | Expected header |
| - | - | - | - |
| `execute_sql` | `region`, `"x-mcp-header": "Region"` | `us-west1` | `Mcp-Param-Region: us-west1` |
| `query_analytics` | `tenant_id`, `"x-mcp-header": "TenantId"` | `acme-corp` | `Mcp-Param-TenantId: acme-corp` |

For the first case, the full set of mirrored headers is:

```http
Mcp-Method: tools/call
Mcp-Name: execute_sql
Mcp-Param-Region: us-west1
```

The test also confirms that `"region": "us-west1"` is still present in the JSON-RPC `arguments`, because mirroring copies the value and leaves the body intact. In the second case, the header lets a multi-tenant SaaS platform direct the call to infrastructure dedicated to `acme-corp`.